Strings like `py39` or `3.9` in a project's manifests, CI configuration or `tox.ini` signal a Python 3.9 floor, and that floor is too low for the 1.x release line of the Claude API's Python SDK. The declared minimum must go up to at least 3.10 before the project adopts the new major version. The reason is that `anthropic` 1.x supports nothing older than Python 3.10.